An electrician tracks every project as a job under its customer in QuickBooks. His spouse, who runs the office, wants a correct top-customer ranking and needs to know which lines to throw out, since some customers appear twice.

The business-pulse skill in Anthropic's Small Business plugin gives Claude an exact fix: before ranking or summing, drop the rows whose metadata type marks them as a total, and keep the parent summary row. The step is needed because the QuickBooks sales-by-customer summary returns both rows, with an identical figure, for any customer that has sub-customers or jobs.

The skill calls the duplication a guaranteed error on any book that uses jobs or sub-customers, and it says that in the trades this is most books. The electrician's books use jobs, so the filter applies to them.